Before a watchlist and materiality threshold get written to the configuration file of the Regulatory Counsel Plugin, three things happen in order. The existing configuration is checked; the user is interviewed, with role and integrations (Part 0) coming ahead of the questions about regulators, policy location and materiality; and the policy folder is connected and its policies indexed. That sequence is the workflow of `cold-start-interview`, the setup skill of `regulatory-legal` in the anthropics/claude-for-legal repository.